A desktop extension is a Claude connector that runs locally on a computer, and it is installed from within the Claude Desktop app.

1. Download and install the Claude Desktop app.
2. Open the app and go to Settings > Extensions.
3. Browse the available extensions and click Install.
4. Follow any additional setup steps specific to that extension.